An associate has to tell a client how a planned product launch is regulated in three different countries. He dreads ending up with one long pile of statutes and rulings that he must then sort by country himself.

Legora, the legal work platform powered by Claude and listed on the Claude Marketplace, describes a legal research capability aimed at this. According to Legora's listing, a user can "search across regulatory sources and case law, and get findings organized by jurisdiction." Two parts of that matter to the associate. The search spans both regulatory material and court decisions. The results come back grouped by jurisdiction, so the findings for each of his three countries would sit together, matching the country-by-country answer the client asked for.